An admin or owner whose organization is on Claude Platform on AWS takes a different path to start linking a cloud account for end customer user profiles. Other organizations go directly to Anthropic's Verification Portal, while this one, if it is the organization that creates the user profiles, enters through the Claude Console. Signing in happens from AWS and requires the **Admin** role. From there, the Grants or Programs page (platform.claude.com/settings/grants) holds the control to click, labeled **Open Verification Portal**.